**Chatty question, sorry! We pushed a prompt update, some open conversations already ran on it, and now I'm tempted to roll everyone back to the original. Safest option?**

A rollback would hurt those conversations. Preserved thinking on the Claude API ties each `thinking` block to the conversation before it. A conversation's newest thinking was produced after its latest `system` and `tools`, so restoring an earlier version invalidates that thinking. Store, per conversation, the `system` and `tools` of its last successful request and keep sending them. New versions go only to new conversations.

Two kinds of change still reach running conversations. A tool removed or an instruction changed for safety is appended as a `tool_removal` block or system message. A secret, injected text or personal data you must delete is removed outright, along with all thinking blocks.